After merging a patch late in the evening, a site reliability engineer still has two chores left: confirming that the problem is gone and writing up what happened. In Anthropic's CI on-call setup, which Sachin Malhotra described on August 18, 2026, Claude Tag takes on both. To verify that a fix worked as intended, Claude uses many of the same MCP Connectors and tools it used for the investigation; those connectors wire in Grafana, the log store, PagerDuty, GitHub, Kubernetes and Slack incident channels. For the write-up, the standing instructions in oncall.md, the root instruction file, tell Claude to write a post-mortem to lessons.md, the running log of resolved incidents, and for the handoff SITREP, or situation report.